A command-line research client shows "connection lost?" whenever output goes quiet. The warning keeps firing at the same moment: just after Claude decides to read a link the user supplied.

That silence is expected. With streaming enabled in the Messages API, events from the web fetch tool (which retrieves a webpage or PDF for Claude) travel in the same stream as the text, and the stream pauses while the content is retrieved. The order is:

1. A `server_tool_use` block named `web_fetch` starts.
2. The URL streams in through an `input_json_delta`.
3. The stream pauses while the fetch runs.
4. A `web_fetch_tool_result` block delivers the results.
5. Claude's response continues.

The client can use these events to set its status line. Once the URL has streamed, it shows "reading page" in place of the warning, and it clears that message when the `web_fetch_tool_result` block arrives.